How often does the agent get it right on the first try? A job-board startup wanted that figure for its salary-benchmark reports and counted passes recorded at round 1. The number looked far too low, because the query was really counting second attempts.

In Claude Managed Agents (beta, `managed-agents-2026-04-01`), an outcome is a task that a grader scores against a rubric after each iteration. The `iteration` field is 0-indexed, so the grader's first pass is `iteration: 0`. It appears on `span.outcome_evaluation_start`, sent when the grader begins scoring that iteration, and on `span.outcome_evaluation_end`, sent when it finishes.

```python
def passed_first_time(event: dict) -> bool:
    return (
        event["type"] == "span.outcome_evaluation_end"
        and event["result"] == "satisfied"
        and event["iteration"] == 0
    )
```

This Python filter takes parsed events. For labels that people read, add 1 to `iteration`.